The Revolut X plugin for Claude includes two knowledge base tools, `list_kb_articles` and `search_kb`. They are the last two entries in the tool list that the Claude marketplace shows for the plugin. Revolut LTD. makes the plugin, whose other tools cover setup, authentication, market data, balances, orders and backtesting.